How does a client learn which day of Claude Enterprise engagement data is the latest one ready? It requests the date it wants and reads the response. When that date is not available yet, the Claude Enterprise Analytics API's engagement and adoption endpoints answer with a 400 error stating the newest available day, which is more reliable than a hard-coded time. A gap lasting far beyond the usual lag generally means a data pipeline failed at Anthropic, and a persistent one should go to support.